**I wish the `anthropic` crate had a helper it currently lacks. Is there an official place to pitch the idea?**

Yes. Open an issue on the GitHub repository of the Anthropic Rust SDK:

https://github.com/anthropics/anthropic-sdk-rust/issues

That one tracker takes three kinds of feedback about the SDK, which is in beta: suggestions like yours, bug reports and questions.

If your idea concerns a Claude API feature that the SDK has no types for, you may not need to wait. You can send an untyped parameter with `extra_field()`, as in `params.extra_field("new_parameter", true)`. For an endpoint that has no SDK method, the client offers `get()`, `post()` and other HTTP methods.